At an architecture firm, Priya has registered a company-owned application in Microsoft Entra so that Claude can work with staff mail and calendars. She wonders what access to give it, and whether she must also open the approval link that Anthropic publishes.

For Claude for Outlook, an organization's own single-tenant Entra app needs four Microsoft Graph delegated permissions, added under API permissions:

```
Mail.ReadWrite
Calendars.Read
User.Read
offline_access
```

Priya adds them and selects "Grant admin consent" for her tenant. She also puts the app's client ID into the add-in's manifest as `graph_client_id`, so the add-in uses her application.

With this option she skips Anthropic's admin consent link entirely. The architects see no Microsoft permissions prompt, because the tenant has already consented to its own application.